`policy-drafting`, a skill in the employment-legal plugin of Anthropic's anthropics/claude-for-legal repository, uses an output template with three parts: the Core Policy, the State Supplements and internal Drafting Notes. The notes must be removed before the policy is inserted into the handbook:

```markdown
## Drafting Notes (internal — remove before handbook insertion)

- **Jurisdictional scan:** [which states checked, which have variance]
- **Conflicts with existing handbook:** [none | list]
- **Law currently shifting:** [any state where this is in flux]
- **Review cadence:** [when to revisit — annual, or when X happens]
```